**Two result blocks, side by side: code execution output in the Anthropic Go SDK**

Code execution is a tool that Anthropic runs on its servers, and its output returns as a content block in the response. A Go program can meet two such block types.

| | `BashCodeExecutionToolResultBlock` | `CodeExecutionToolResultBlock` |
|---|---|---|
| When it appears | Returned by `CodeExecutionTool20260521Param` | Can come instead when another tool in the request lists code execution in `AllowedCallers` |
| `Content.Stderr` | Yes | Yes |
| `Content.ReturnCode` | Yes | Yes |
| `Content.Stdout` | Yes | Yes, unless the result is encrypted |

The second column matters more often than it seems, because `web_search_20260209` and later versions list code execution in `AllowedCallers` by default. A request that pairs one of those web search versions with code execution should handle both types.

On the Bash block, `Content` is a union: it takes different shapes, and `b.Content.Type` says which one is present. Test that field before touching the others. Any files that Claude wrote are listed in `b.Content.Content`, with one `FileID` for each.

```go
switch b := block.AsAny().(type) {
case anthropic.BashCodeExecutionToolResultBlock:
    if b.Content.Type == "bash_code_execution_result" {
        fmt.Println(b.Content.Stdout, b.Content.ReturnCode)
        for _, output := range b.Content.Content {
            fileIDs = append(fileIDs, output.FileID)
        }
    } else {
        fmt.Println("error:", b.Content.ErrorCode)
    }
case anthropic.CodeExecutionToolResultBlock:
    switch b.Content.Type {
    case "code_execution_result":
        fmt.Println(b.Content.Stdout, b.Content.ReturnCode)
    case "encrypted_code_execution_result":
        fmt.Println(b.Content.ReturnCode, b.Content.Stderr)
    default:
        fmt.Println("error:", b.Content.ErrorCode)
    }
}
```

The encrypted branch prints the exit code and standard error only, since no readable standard output exists there.